A construction-software startup wants Claude to produce one very long project handover document from a Python background job. The job writes a file at the end and has no use for partial text.

With a large `max_tokens` value, the Anthropic Python SDK requires streaming to avoid HTTP timeouts. Calling `stream.get_final_message()` inside the stream's `with` block collects all events into a complete `Message`, so the job never touches an event:

```python
import anthropic

client = anthropic.Anthropic()

with client.messages.stream(
    max_tokens=128000,
    messages=[{"role": "user", "content": "Write a detailed project handover document..."}],
    model="claude-opus-5-6",
) as stream:
    message = stream.get_final_message()

for block in message.content:
    if block.type == "text":
        print(block.text)
```

`message.content` is a list of content blocks. The `block.type == "text"` check selects the text blocks before `block.text` is read. The object is identical to what `client.messages.create()` returns.